**Usage warnings in Claude Code for gateway spend caps**

Usage warnings tell a developer that they are approaching a spend limit set on a Claude apps gateway. Claude Code issues the first warning once utilization passes 75% and a second one past 95%. Because a developer can have several caps, such as a daily and a monthly one, the thresholds are measured against the most-consumed cap. Both sides need v2.1.225 or later: Claude Code on the developer's machine and the gateway server.